If an Admin API listing of Claude Enterprise groups shows fewer entries than expected, consider which key made the call. A key tied to one organization, even with `read:rbac_groups` and `write:rbac_groups`, sees the groups available to that organization. Complete coverage comes from a key that works across all organizations. The two views can differ because groups are held at the level of the parent organization and all the organizations beneath it.